**Defaults for `--alpha`, `--power` and `--dropout`**

`--alpha`, `--power` and `--dropout` are three flags passed to `scripts/sample_size_calculator.py` by the clinical-trial-protocol skill in Anthropic's life-sciences repository. Alpha is the Type I error rate and dropout is the expected dropout rate. All three are optional for the user. If no custom values are supplied, the calculator is run with alpha at 0.05, power at 0.80 and dropout at 0.15, for continuous and binary endpoints alike.

```bash
  --alpha [user provided or 0.05] \
  --power [user provided or 0.80] \
  --dropout [user provided or 0.15] \
```